**Docker "permission denied" fix (nextflow-development skill)**

Among the common issues in the installation guide of the nextflow-development skill, part of Anthropic's bio-research plugin, is a Docker "permission denied" problem. The guide's fix has two steps. First, the current user is added to the `docker` group; second, the user logs out and back in.

```bash
sudo usermod -aG docker $USER
# Log out and back in
```